The ClickUp plugin for Claude has three tools that deal with ClickUp spaces and lists. One of them, `searchSpaces`, concerns spaces. The other two, `getListInfo` and `updateListInfo`, concern lists, with one named for getting list information and one for updating it. All three appear among the 13 tools on the plugin's page in the Claude marketplace on claude.com.